**The simple approval sequence for custom tools, and where it fails**

The simple approval sequence in Claude Managed Agents handles a custom tool call whose `evaluated_permission` is `ask` in three moves: send `user.tool_confirmation`, run the tool, send `user.custom_tool_result`. It has one weakness. An interrupt can close the call while a person is still approving it, and a client limited to these moves executes the closed call anyway. Clients that real users depend on add a wait for the server's echo of the `allow` on the stream before the run.